An auction-catalog site's Google Cloud rules say which companies may be given permissions, with no way to name a single account. Its developer needs to admit only a short list of accounts so that Anthropic can use a bucket for customer-owned storage, part of Enterprise Frontier Safeguards (EFS, in beta).

The rule in force is `constraints/iam.allowedPolicyMemberDomains`. Its entries are whole organizations, so the EFS accounts cannot go into it individually. One route uses the constraint that does accept single accounts, in this order:

1. On the bucket's project, enforce `constraints/iam.managed.allowedPolicyMembers`. List your own organization together with the required accounts: Anthropic's seven and the project's Cloud Storage service agent, each prefixed with `serviceAccount:`.
2. Override `constraints/iam.allowedPolicyMemberDomains`.

The alternative is to lift the domain constraint around each apply that adds or replaces a grant. Either policy change may take up to 15 minutes to take effect.